`switchModelsOnFlag`, the Claude Code setting that governs what follows when a safety classifier flags a request, can be placed in any settings file. It also appears in `/config` under the label **Switch models when a message is flagged**, offering **Switch automatically** and **Ask each time**. The key is unset by default. In that state Claude Code switches to the fallback model automatically, though it may ask first in an interactive session.